A moving company connects Claude to its crew-scheduling server through two deployments in one Kubernetes cluster and a paused one on a Linux machine. The developer's inventory of trusted certificates has a single line for the cluster and nothing for the paused deployment.

That inventory is incomplete for a Claude Enterprise MCP tunnel. The list of certificate authorities (CAs) in use, meaning the CAs that Anthropic verifies the company's proxy against, comes from printing the CA fingerprint of each install of the tunnel. Stopped installs count, and so do installs that share a cluster or host. On Helm, each install is addressed by its own name and cluster context. On Docker Compose, each one is addressed by its own deployment directory. The developer therefore prints three fingerprints: one for each Helm install and one from the stopped Docker Compose install's directory.